A parent-organization key reads the Access Transparency transparency logs (beta) of enrolled child organizations one at a time, because no request spans more than one organization's log. Each call from such a key has to identify one child, by `org_...` tagged ID or by organization UUID. Keys at the organization level read their own log without naming it, and may name only themselves if they do. In both cases the Compliance API takes the identifier in the `organization_id` query parameter.